Surveys is an option in Claude's Analytics settings for Team and Enterprise organizations, found at Analytics > Surveys. It asks users short, in-product questions about what they're getting out of Claude, then shows the aggregated answers for review. Users encounter a survey as a small card displayed in Cowork or in chat, so the question reaches them inside the product itself.